**Q: I've used plenty of bots that stop at "here's the problem." Does Claude's oncall plugin go any further once it has a confirmed finding?**

A: It does. In the claude-tag-oncall plugin for @Claude Tag in Slack, investigation leans towards fixing. A confirmed finding comes with a concrete fix proposal that covers five things: what to do, where, the expected effect, how to verify it, and how to undo it. Once the fix has been run, either by Claude after confirming with the person who asked or by a person, Claude is told to check the same signal again and show the before/after. When Claude can't act, the plugin has it hand over the exact steps and name who could run them.